A finance manager at a crypto fund keeps her books in TRES Finance and already works in Claude Code most days. She wants to check how her company's account is configured, and change a few options, from the same terminal.

The tres-settings-management skill covers this. It is one of the skills in the TRES Finance plugin for Claude Code, the official plugin for blockchain accounting workflows, ledger management and transaction analysis. The plugin lives in the folder `tres-finance-plugin` of the GitHub repository anthropics/claude-plugins-community, and the skill's file is `tres-finance-plugin/skills/tres-settings-management/SKILL.md`.

The skill lets users view and modify two kinds of configuration: Organization Settings, which apply to the whole organization, and Platform Settings, which apply to individual blockchain or exchange platforms. It works through the TRES MCP GraphQL API, reading values with GraphQL queries and changing them with mutations, the GraphQL operations that write data.